Priya leads a three-person team at a tutoring startup, and her backlog holds several Zoom projects: saving class recordings, putting meetings inside the mobile app, and adding a note-taking bot. She wants to know which pieces each project requires before she estimates any of them.

The partner-built Zoom plugin in Anthropic's knowledge-work-plugins GitHub repository has a lookup for this. Its `zoom-general` skill, a background reference for cross-product Zoom questions, contains a "Common Use Cases" table. Each row names an integration scenario, describes it, lists the plugin skills needed to build it, and links to a use-case or reference file.

Priya finds the Meeting Bots row, for example. It lists `meeting-sdk/linux` plus `zoom-rest-api`, with `zoom-webhooks` optional, and links to `use-cases/meeting-bots.md`. The table lives in `partner-built/zoom-plugin/skills/general/SKILL.md`.